Players of a chess-coaching app like the side panel that shows how the coach weighs a position. After an upgrade to Claude Opus 5.6, the panel stays empty while the model works and then fills all at once. The developer suspects a buffering bug in the front end.

The front end is fine. The panel is fed by thinking with `display: "summarized"`, which returns a summary of the model's reasoning. On Claude Opus 5.6, that summary text arrives only when the thinking block ends. Claude Sonnet 5.6 delivers it the same way, so switching between those two models won't bring back a running commentary.

The panel has to be designed around that timing. It can show a waiting indicator while the thinking block is open, then render the summary in one piece when the block ends.